**Q: Long PRD draft from Claude Cowork, limited time. How do I know which parts to check first?**

Ask Claude Cowork to mark its own uncertainty. Add this line to the prompt you use to request the PRD (product requirements document):

```
flag anything you're not confident about
```

The flags show you where to look first when you review the draft. They are a starting point for your review. Cowork fills gaps with reasonable guesses, so before the PRD goes to design review you should also read its goals and non-goals against your interview answers and confirm that each flagged open question is one you left open.